Claude for Excel requires SharedRuntime support, so the add-in does not run on older builds of Microsoft 365 Excel that are below the SharedRuntime threshold. The desktop builds it supports are Excel on Windows with a Microsoft 365 subscription at build 16.0.13127.20296 or later, and Excel on Mac at version 16.46 or later, build 21011600 or later. On Mac it also needs macOS 13.3 or later.